# Code review: stop reasons in an orchestration-mode main loop

The code under review is a Python agent loop for the Claude API, meant to match Anthropic's orchestration-mode example on `claude-opus-5-6`, where the model can call a fan-out tool named `Workflow` and a bash tool. Each iteration calls `client.messages.stream` with `model`, `max_tokens=64000`, `system=SYSTEM_PROMPT`, `output_config={"effort": EFFORT}`, `tools=[WORKFLOW_TOOL, BASH_TOOL]`, `messages` and `timeout=REQUEST_TIMEOUT_SECONDS`, then reads `stream.get_final_message()`. That part is correct, including the `system` prompt that never changes when the mode is toggled. The submitted draft continues:

```python
self.messages.append({"role": "assistant", "content": response.content})
if response.stop_reason != "tool_use":
    return "".join(b.text for b in response.content if b.type == "text")
```

**Keep the append.** `response.content` should be stored as an assistant message after every call.

**Handle `pause_turn`.** The draft returns early, whereas the example simply calls again.

**Handle truncated tool calls.** A response can hold `tool_use` blocks and stop at `max_tokens`. The draft leaves them unanswered. The example's test returns text only when there are no calls or the stop reason is neither `tool_use` nor `max_tokens`:

```python
if response.stop_reason == "pause_turn":
    continue
calls = any(block.type == "tool_use" for block in response.content)
if response.stop_reason not in ("tool_use", "max_tokens") or not calls:
    return "".join(b.text for b in response.content if b.type == "text")
```

In the `max_tokens` case, skip execution and give each call the output "cut off at max_tokens, so not run" with `is_error` true before looping.

**Answer every call.** Each `tool_use` block gets `{"type": "tool_result", "tool_use_id": block.id, "content": output, "is_error": is_error}`, and all results go out together in a single user message. A tool name the loop does not recognize receives the error `unknown tool: <name>`.

**Bound the loop.** Wrap it in `for _ in range(MAX_MAIN_TURNS)`, which caps iterations per user turn, and return "(hit the main loop turn limit before finishing)" when the cap is reached.